**Pairing session: a 400 after changing models**

Priya and Tom maintain a Python support assistant built on the Claude API. This exchange followed a failed deploy.

**Tom:** I pointed the service at another model, and requests now fail with HTTP 400: `role 'system' is not supported on this model`.

**Priya:** That comes from the entry we append to `messages` when a supervisor flips a mode, the one shaped like `{"role": "system", "content": ...}`. It is called a mid-conversation system message, and only some Claude models take it.

**Tom:** Did I drop a beta header somewhere?

**Priya:** There is none to drop. Where a model has the feature, plain `client.messages.create` uses it. The error is about the model you picked.

**Tom:** Why do we append anything? We could rewrite the top-level `system` value on each flip.

**Priya:** Prompt caching matches on the prefix of a request, and an edit inside that prefix invalidates whatever comes after it. Appending to `messages` keeps the cached prefix whole. The appended entry also has operator authority, which is what a mode switch or a piece of injected state calls for.

**Tom:** So I go back to a model that supports it. I would still like to watch the SDK while I retest.

**Priya:** Set the `ANTHROPIC_LOG` environment variable. The Anthropic Python SDK recognizes `info` and `debug`, and it sends its output through the standard library's `logging` module.

```bash
ANTHROPIC_LOG=info python support_bot.py
```

**Tom:** I will revert the model name and start with `info`.